**Reviewing how an agent's memory changed over time**

Seeing a memory store's current files is one task, handled by `client.beta.memory_stores.memories.list`. Seeing the history of writes behind them is another. In Claude Managed Agents (public beta), each write to a memory store leaves an unchangeable version linked to its session, and a developer who wants to look through that record in the Anthropic Python SDK turns to the `list` method of `memory_versions`. The beta API may change before general availability.

```python
client.beta.memory_stores.memory_versions.list(...)  # review history
```